A ferry operator's timetable bot was written back when lookups were declared in a `functions` list. Its new maintainer fears she must rewrite every definition before she can even try Claude.

She can test first. Anthropic's OpenAI SDK compatibility layer handles both of OpenAI's function calling styles. In `tools[n].function` and in the older `functions[n]`, the fields `name`, `description` and `parameters` are fully supported. The `strict` field is ignored in each. Conversation history works in either style too, because `assistant` messages fully support both `tool_calls` and `function_call`.

A rewrite still has a reason behind it: OpenAI has deprecated `functions` and recommends `tools`. The layer itself is primarily for testing and comparing model capabilities, and it isn't considered a long-term or production-ready solution for most use cases.